The retrieve and messages endpoints for Compliance API local sessions, which are sessions run on users' machines in a Claude Enterprise organization, respond with 404 when zero data retention (ZDR) is in effect for the requested session. The list endpoint is consistent with them: it excludes the same session from its results, so none of the three returns it.